`agent.tool_use`, `agent.mcp_tool_use` and `agent.custom_tool_use` are the three event types in Claude Managed Agents that report a permission outcome. Each carries `evaluated_permission`, the result of the permission check for that call, with the value `"allow"`, `"ask"` or `"deny"`. The field is reported under any permission policy, so it is not limited to tools that use `auto`. One exception applies: some `agent.custom_tool_use` events, which announce calls to tools that your own application runs, have no `evaluated_permission` field.